**Labels on a dashboard may echo the request**

Ask a Claude Managed Agents (beta) agent which contracts have a change-of-control clause, and the workflow run it starts, one execution of the program it writes, may be titled "Find change-of-control clauses." The overlap occurs because the model authors the titles and summaries of the run and of its stages (phases). A run's title can instead come from the server. These labels are the `name` and `description` fields delivered in `workflow_run.created`.